A team facing an unfamiliar legacy system first needs to know what is in it, how complex it is, where its technical debt and security problems lie, and which modernization pattern suits it. In Claude Code, Anthropic's code-modernization plugin covers those questions with the command `/code-modernization:modernize-assess`. To examine one system, the user passes `<system> [--show-secrets]`, where the flag is optional. To examine a parent directory holding several systems, the user passes `--portfolio <parent-dir>` instead.